Carlos administers Windows servers and has Claude Code run its commands through Microsoft's shell. A colleague who works with Bash mentions that some commands go through without a confirmation each time. Carlos asks whether his shell is treated as a second-class option in that respect.

It no longer is. Claude Code 2.1.119 allowed commands from the PowerShell tool, the tool through which Claude Code runs PowerShell, to be auto-approved in permission mode. Auto-approval means that a command runs without stopping for a manual yes. The change was made to match Bash behavior, which already allowed it.

The release says that PowerShell commands can be auto-approved, which is not a promise that every command will be. For Carlos, the step is to update to 2.1.119 or later, where the two shell tools behave alike on this point.